A parallelization workflow scales well as an application built on Claude grows. The pattern divides a complex task into specialized sub-tasks, runs them in parallel and aggregates their results in a final step. Adding new options or criteria, such as a new material type in an app that recommends materials for a part, doesn't complicate the sub-tasks that already exist.